A background job that reacts only to failed HTTP calls will treat a declined Claude API request as a success. The status it receives is 200, no matter whether the output never started or ended partway. Neither its error handler nor an automatic retry catches the outcome, so detection must be written into the job's own code. This successful but unanswered or half-answered response, caused by a safety classifier, is a refusal.